AI-powered artifacts, which are Claude creations with AI capabilities embedded in them, were illustrated with flashcards in Anthropic's June 25, 2025 announcement. A user could ask Claude for a set of flashcards on one topic, which yields a single-use artifact. The user can instead ask Claude to build a flashcard app whose users pick their own topic and generate their own cards. That version is an interactive app that can be used and shared more broadly.